The cold-start interview in Anthropic's commercial-legal plugin asks about automatic escalations, meaning the triggers that send a contract issue up the chain regardless of dollar value. It lists three typical answers: unlimited liability, IP assignment to the counterparty, and anything on a "never accept" list from the team's playbook of negotiating positions. The interview also asks how people escalate today (Slack, email, a ticket or a standing meeting) and what turnaround is realistic (same day, 24 hours or end of week).